**I've built software for years but never an AI project. Does the AI School by MakeBox plugin help with the initial setup, such as an AGENTS.md file?**

Yes, through its `project-starter` component. In the plugin's Claude marketplace listing, `project-starter` helps a learner begin their own AI project by supplying two things from AI School by MakeBox: a Markdown project structure and prompts that can be copied. The situations that the listing names for it include setting up a project folder and writing `AGENTS.md`. The component is aimed at a project of the learner's own, whereas working through the school's lessons belongs to a different component, `lesson-navigator`.